To get only the letter of a multiple-choice answer from Claude Opus 4.5, end the request's messages right before the letter and limit output to one token, as in this `ant` CLI call to the Claude Messages API:

```bash
ant messages create \
  --model claude-opus-4-5-20251101 \
  --max-tokens 1 \
  --message '{role: user, content: "What is Latin for ant? (A) Apoidea, (B) Rhopalocera, (C) Formicidae"}' \
  --message '{role: assistant, content: "The answer is ("}'
```

It returns `C` with a `stop_reason` of `max_tokens`. Raise `max_tokens` when the answer runs longer. The closing `assistant` message that makes the letter come first is called a prefill.